**Q: To hook AgentPhone up to Claude, I'll need to generate an API key and paste it in, won't I?**

No, the AgentPhone connector requires no API key in Claude. It connects via OAuth, an authorization flow in which you grant access using your AgentPhone account, and the connector's Claude marketplace listing says that connecting takes seconds. You do need an AgentPhone account for this, and sign-up is free at agentphone.ai. AgentPhone gives AI agents their own phone line. Through the connector, an agent or you in Claude can buy a dedicated US or Canada number, send and receive messages, and place voice calls through tool calls.